A logistics company already calls Claude on AWS for single replies and now wants to run agents that chase late shipments. The developer reads what the existing endpoint lacks, checks its region table, and assumes both apply to the agent project as well.

They do not. Claude Managed Agents is available on Amazon Bedrock, and it has its own endpoint, its own client, its own setup and its own permission policy defaults. The features listed as unsupported on `bedrock-mantle`, the endpoint that serves the Messages API for Claude in Amazon Bedrock, describe that endpoint alone. The region table of endpoint types likewise covers only the Messages API.

For the shipment agents, the developer should follow the Claude Managed Agents setup for Amazon Bedrock, check what differs there, and choose from its separate list of 14 AWS regions.